**I'm fairly new to all this and don't run a popular project of my own. Mostly I send fixes to other people's repos. Is there any route into the Claude for Open Source Program for someone like me?**

There is, under the category named active contributors. Anthropic invites you to apply if you've authored 100 or more pull requests that were merged into repos you don't own in the last 12 months. Each part of that condition matters. The pull requests have to be merged, so open or rejected ones don't add to the count. They have to land in repos owned by someone else, and they have to fall within the last 12 months. The program offers 6 months of free Claude Max 20x.